The Spend Limits API handles per-member spending in Claude Enterprise and has two scopes, or permissions, for an Enterprise Admin API key. `read:spend_limits` shows the limit that applies to each member and the increase requests that members have made. `write:spend_limits` sets or clears a per-user limit and approves or denies increase requests. The write scope doesn't cover the read endpoints, so a key that both views and changes limits holds the two together.